Suppose sessions call `storage.googleapis.com` and `bigquery.googleapis.com` with an access token, and call `example.com` with an ID token. Two YAML entries in the secrets file of Claude Code's self-hosted Agent Proxy cover that, one for each `identity` value, which is the most the file may contain:

```yaml
gcp-access:
  identity: gcp_access_token
  allowed_hosts: [storage.googleapis.com, bigquery.googleapis.com]
  scopes: [https://www.googleapis.com/auth/cloud-platform]
gcp-id:
  identity: gcp_id_token
  allowed_hosts: [example.com]
```

The top-level keys `gcp-access` and `gcp-id` are the entries' ids, and `identity` stands where a `material` field would otherwise go.